Claude can end up with more network access after an admin removes a rule that looked purely permissive. A default allow entry in a Claude Tag Bundle passes only `GET`, `HEAD`, and `OPTIONS`, so it may be what refuses a `POST` that Claude's sandbox environment would otherwise let through. Removing a block entry can expose its hosts in the same way. For Claude Enterprise organizations on the beta Claude Tag API, that is the risk in deleting either kind of domain entry.